A solo consultant is about to put her ticket bot on a public address. She realizes that a stranger who found the install link might connect their own team and use the AI agent through her account.

The Linear × Claude Managed Agents quickstart in the anthropics/claude-quickstarts repository addresses this under "Before you expose it". Two facts create the risk. The `/oauth/authorize` route has no login in front of it, and every mention from an installed workspace runs a session on the operator's Anthropic credentials, which here are hers.

For that reason, the first Linear workspace to install owns the bridge. Installs from any other workspace are refused and revoked. Ownership goes to whichever workspace installs first, and she can pin the choice by setting `LINEAR_ALLOWED_ORG_IDS` in `.env`.